A small team's Model Context Protocol (MCP) server summarizes support tickets, and it gets its language-model output through the protocol rather than calling a model provider itself. The lead developer, Amara, asks whether that design will last.

Her server depends on MCP Sampling, which SEP-2577 deprecated in specification revision 2026-07-28. Sampling remains part of the specification for now but is scheduled for removal. Its earliest removal is the first revision released on or after 2027-07-28, and the actual removal is a Core Maintainer decision that may come later.

The migration path from Sampling is to integrate directly with LLM provider APIs. For Amara, that means the ticket server calls a provider's API for its summaries. Existing implementations SHOULD make this move before the earliest removal, and new MCP implementations SHOULD NOT adopt Sampling.